**I already have a website. Was Rocket.new planning anything for redesigning existing sites, or only for building new ones?**

At the time of Anthropic's case study, the Rocket team was building a feature for this. Users who had seen what the Claude-based platform could create from scratch started asking whether it could revamp their current websites too, and that response shaped the roadmap. In the feature as described, a user inputs a URL and specifies constraints, and the system rebuilds the site accordingly. Two example constraints were given: keep the SEO intact while redesigning the visuals, or preserve the copy while updating the layout. The feature was described as under construction, not as released.